To give a workbook's formulas computed values, LibreOffice evaluates them on a copy, and nothing but the resulting values goes into the actual file. The timeout is 30 seconds unless another number of seconds is passed as an argument. The script that drives this is `recalc.py` in Anthropic's xlsx skill (anthropics/skills repository), invoked relative to the skill's directory:

```bash
python scripts/recalc.py output.xlsx [timeout_seconds]
```